**Q: Could someone show me the `user` message that follows a `wait` call once my background job has finished? I'm unsure what shares that message.**

**A:** With async tools on the Claude Messages API, the next `user` message holds an ordinary `tool_result` block for the `wait` call, plus any late results, which are later `tool_result` blocks for calls first answered with `status: "running"`. Here `toolu_02` is the `wait` call and `toolu_01` is the job:

```json
[
  { "type": "tool_result", "tool_use_id": "toolu_02", "content": "A result arrived." },
  { "type": "tool_result", "tool_use_id": "toolu_01", "content": "job-58: backup finished." }
]
```

The answer to `wait` can't have `status: "running"`. If the user sent a message while you left the call unanswered, their text goes last in this same message, after the late results.